**Cases where `Agent terminated early due to an API error` does and doesn't appear**

`Agent terminated early due to an API error` is not what Claude receives for every interrupted subagent in Claude Code. If a rate limit, overload, or server error cuts off a foreground subagent that has already written text output, Claude gets that partial output, marked as incomplete, in place of the message. A subagent whose only output was tool calls does get the error. In v2.1.199, the tool-calls-only case returned an empty partial result instead.